The **Permission mode** option on claude.ai/code changes which actions Claude can take in a Claude Code session without asking. Reach it by clicking the **+** button in the prompt box. If the option isn't there, use the mode dropdown in the prompt box. The Claude mobile app names the control differently: tap **+** in the prompt box, then the **Permission** row. When that row isn't visible, tap the **More** row first.